**Briefing: Sentry's results with Claude Managed Agents**

**The company.** Sentry runs a software monitoring platform that takes in billions of events each day. For every error it supplies debugging context to development teams, including stack traces, profiling data, trace connections, logs, spans and metrics. Anthropic's customer case study classes Sentry as a medium-sized company in the software industry, based in North America.

**What it built.** Sentry has an AI debugging agent called Seer. Using Claude Managed Agents, a suite of composable APIs for building and deploying cloud-hosted agents at scale, Sentry gave Seer end-to-end automation that runs from detecting a bug to producing a merge-ready pull request. The company did this without building a custom agent runtime from scratch.

**Reported volume.** The case study credits Sentry's use of Claude with two figures:

- The ability to efficiently process over 1 million RCAs a year, where RCA stands for root cause analysis.
- Near immediate reviews provided on over 600k pull requests a month.

**Reported effort.** The initial Managed Agents integration was the work of a single engineer and shipped in weeks instead of months, the case study says.

**Reported ongoing cost.** Indragie Karunaratne, Senior Director of Engineering, AI/ML at Sentry, said the gain went beyond the first release. By Karunaratne's account, Managed Agents also eliminated the continuing operational overhead of maintaining bespoke agent infrastructure.